Custom instructions in Claude Tag, the standing guidance Claude reads in Slack, have different authors at each scope. An Owner of the Claude organization can write them for any scope: **Slack**, workspace or channel. A Claude Tag admin can write them for workspace and channel scopes. Channel members and channel managers can write them for the channel scope, unless members are restricted through the **Channel member edits** setting.